When a workflow that sends Claude requests through Amazon Bedrock, Google Cloud's Agent Platform, or Microsoft Foundry fails, sorting the failure first narrows the search. Ask whether the run hit an authentication error, or whether the trouble concerns the trigger or CI. Those two categories, authentication errors on one side and trigger and CI problems on the other, are where a failing Claude Code GitHub Actions run with a cloud provider usually breaks.